**Avoiding endless loops and falsely complete answers**

Two problems can affect a Model Context Protocol (MCP) client that sends queries to Claude. A query can keep requesting tools without reaching an answer, which is solved by limiting the number of tool rounds, as the TypeScript "Build an MCP client" tutorial does with `MAX_TOOL_TURNS`. A reply can also be truncated or declined, and without a check it could look like an empty answer. Telling those replies apart from finished ones means reading the reason Claude stopped, such as `max_tokens` or `refusal`, which arrives in `stop_reason`.